**`SKILL.md`: where a skill is defined**

A `SKILL.md` file is the definition of an Agent Skill in the Claude Agent SDK. Skills are filesystem artifacts, so each one is created as a `SKILL.md` file placed in a directory of its own. A typical project location looks like this, with `<name>` standing for the skill's directory:

```
.claude/skills/<name>/SKILL.md
```